**Which Datarails FinanceOS tools would Claude use to find our data, read it and check its quality?**

For finding and reading data, the Datarails FinanceOS connector for Claude includes these tools:

```
list_data_models
list_business_metrics
list_aliased_fields
get_fields_by_id
get_data_by_alias
get_data_by_id
```

Going by their names, the three `list_` tools cover data models, business metrics and aliased fields, while the data tool comes in a `by_alias` and a `by_id` form. Profiling has two tools of its own, `profile_categorical_fields` and `profile_numeric_fields`, one named for categorical fields and the other for numeric fields. The connector's listing on Claude's plugin marketplace names profiling data quality among its capabilities.